**Picking a deployment by where the history should be stored**

If session history should sit in storage that you operate, look past the option of hosting just the sandboxes. Under self-hosted sandboxes, Anthropic runs the rest of Claude Managed Agents and holds the transcripts until you delete them, outside the coverage of legacy zero data retention (Legacy ZDR). You'd need to run the server as well. The conversation would still travel in model calls to the inference provider, the service that answers them, but the transcripts would be yours to store. That option is self-hosted Claude Managed Agents.